Twelve zeros drag down the average for a board-game rules explainer built on the Claude API. Looking closer, its developer finds that those twelve cases never produced an answer: her runner killed them for taking too long and filled in 0 so the table had no blanks.

Cutting the cases off was correct, since an eval needs a hard per-case wall-clock ceiling, a limit on total case time. Scoring them was the mistake. When the ceiling fires, the attempt is recorded in `errors.jsonl` as a timeout and must never be scored as a zero.

`errors.jsonl` is the sidecar file for attempts that produced no scorable output, each tagged with a failure class. Placed in `results.jsonl`, such an attempt would occupy the `(case, rep)` slot, block resume, and count a plumbing problem as a model failure.